**Create Federation Rule: example request body**

Create Federation Rule (`POST /v1/organizations/federation_rules` on the Claude API) accepts a JSON body describing a rule that binds an external OIDC identity to Anthropic. The example below supplies six fields: `issuer_id`, `match`, `name`, `oauth_scope`, `target` and `workspace_id`. The issuer and the service account that it references must already exist in the same organization, or the call is rejected with a 400 error.

```json
{
  "issuer_id": "fdis_01SDCCSbTxrXDpWc1phhtcfK",
  "match": {
    "claims": {
      "event_name": "push",
      "ref": "refs/heads/main",
      "repository_id": "123456789",
      "repository_owner_id": "987654321"
    }
  },
  "name": "prod-deploy-pipeline",
  "oauth_scope": "workspace:developer",
  "target": {
    "service_account_id": "svac_01SDCCSbTxrXDpWc1phhtcfK",
    "type": "service_account"
  },
  "workspace_id": "wrkspc_01AbCdEfGhJkLmNpQrStUvWx"
}
```